**`next_page` and `page` in List Service Account Workspace Members**

`next_page` is an opaque cursor in the response of the Claude API's List Service Account Workspace Members endpoint. Passing it back as the optional `page` query parameter fetches the following page of results. When no more results remain, `next_page` is null.

```bash
curl "https://api.anthropic.com/v1/organizations/workspaces/$WORKSPACE_ID/service_accounts?page=$NEXT_PAGE" \
    -H "Authorization: Bearer $ANTHROPIC_API_KEY"
```

Here `$NEXT_PAGE` holds the previous response's cursor, and `$ANTHROPIC_API_KEY` holds an `org:admin` OAuth access token, not an Admin API key.